**Choosing how to brief Claude**

A protocol that has to run identically every time is a case where the method itself matters, and Claude should receive it as explicit steps. The situation differs when two conditions hold: you can describe success, and you would welcome a better approach than your own. Then it makes sense to state the outcome instead. The Claude Academy course AI Fluency for Scientists, in beta, presents this as the choice between steps and outcome, and it names no universal winner.